Upgrading the Anthropic Terraform provider should be a deliberate act, done with `terraform init -upgrade`. Until you run that command, all machines can stay on one release, provided they share the record of which release was selected. Terraform creates that record during `terraform init`, choosing the newest release. The file to commit is:

```text
.terraform.lock.hcl
```